**Page reads and `browser_state` fields as untrusted data**

Page reads in the Claude API's browser use tool (`browser_toolset_20260801`) should come from what the page renders, meaning the accessibility tree or the visible text. Raw DOM source is the wrong basis, because it lets hidden text reach Claude. Untrusted input also extends to `browser_state`, a content block that your application includes in tool results to report on tabs and downloads. Tab titles, tab URLs, and each download's `url`, `path`, and `error` are supplied by the page and need the same suspicion as its body text.